Authentication for the Usage and Cost Analytics API (beta) follows the type of organization making the call. Claude Console organizations present a Console Admin API key or some other Admin API credential, for instance an access token holding the `org:admin` scope. Claude Enterprise organizations present a key that has the `read:analytics` scope. A third case covers two cloud platforms: on Claude Platform on AWS and on Claude Models on Google Cloud (Anthropic managed), the platform's own credentials authenticate the request.